**New here. The term "primary thread" keeps coming up for multiagent sessions. What is it, and what will I see on it?**

In a Claude Managed Agents (beta) multiagent session, a coordinator agent delegates to subagents, and each one runs in its own thread. The primary thread is the session-level event stream. It carries the coordinator's trace and a condensed view of the subagents: their thread status transitions and the messages passed between threads. It does not show every tool call that a subagent makes. For one subagent's full activity, use the per-thread endpoints, such as `GET /v1/sessions/{sid}/threads/{tid}/events` to list its events or `GET /v1/sessions/{sid}/threads/{tid}/stream` to stream them.